Claude Tag is used for self-serve data inside Anthropic itself. In its November 2026 guide for startups, Anthropic reported that in one of its data channels over a month, Claude Tag answered more than 75% of the questions people posted, typically within a minute or two. In that setup it works from governed data and the same definitions that analysts use. Those definitions live in a versioned repo, and Claude re-reads the repo in every conversation.